Checking a Claude API cost change on the day it ships splits into two reads. For dollars, the legacy reports have nothing for the current day, so wait until the `data_refreshed_at` value of `/analytics/cost` spans both periods being compared, then take the amounts from `/analytics/cost`. For tokens, a Console organization can request hourly buckets for each of the two periods. The report that supplies those hourly token figures is `usage_report/messages`.